Priya records that directory sync, a security control with no attestation so far, is not in place and that her organization accepts the risk. The Compliance API Activity Feed reports this as a Security posture activity whose `created_at` is the moment she attested:

```json
"created_at": "2026-10-20T15:04:00.220114Z",
"control": "directory_sync_enabled",
"action": "attested",
"status": "accepted_risk"
```

Recording an attestation (a person's statement about a control) where none existed yields the `action` value `attested`, and her chosen position yields the `status` value `accepted_risk`.